`getToken` is a JavaScript example in the oauth skill of the Zoom plugin, from Anthropic's knowledge-work-plugins repository, for S2S OAuth and Chatbot tokens. It checks Redis first. Only when nothing is cached does it POST to `https://zoom.us/oauth/token`, read `access_token` and `expires_in` from the response, and cache the token.

```javascript
const redis = require('redis');
const client = redis.createClient();

const getToken = async () => {
  // Check cache first
  let token = await client.get('zoom_access_token');
  
  if (!token) {
    // Request new token
    const response = await axios.post('https://zoom.us/oauth/token', ...);
    const { access_token, expires_in } = response.data;
    
    // Cache with TTL (10 second buffer before actual expiration)
    await client.setex('zoom_access_token', expires_in - 10, access_token);
    
    token = access_token;
  }
  
  return token;
};
```